**Test plan: interruption handling for a Claude Opus 5.6 client (Python SDK)**

The unit under test builds the continuation request for a Messages API stream that failed. Because `claude-opus-5-6` is in the Claude 4.6 and later group, the saved content goes into a user message with an instruction to carry on:

```python
def continuation_messages(original_messages, partial_text):
    prompt = (
        f"Your previous response was interrupted and ended with {partial_text}. "
        "Continue from where you left off."
    )
    return original_messages + [{"role": "user", "content": prompt}]
```

**Case 1: break during text.** Assert that the added message has the role `user` and contains both the received text and the instruction.

**Case 2: break during a tool call.** Feed in a complete `text` block followed by part of a `tool_use` block. A message can hold `text`, `tool_use` and `thinking` blocks, and a partial tool use block is unrecoverable, so assert that `partial_text` comes from the most recent text block.

**Case 3: break during thinking.** Repeat case 2 with an incomplete `thinking` block and expect the same resume point.

**Case 4: strict tools or structured outputs.** Assert that `continuation_messages` is never called, that the partial output is dropped, and that the original request goes out again.

**Case 5: failure while resuming.** For a request that enables Resumable Messages (beta), take the resumption token from the `message_delta` event, send it in a resuming request, and fail that stream. Assert that the client repeats the request with the same token.

**Out of scope.** Assembling events into a message is left to the SDK. Its built-in message accumulation and error handling are the recommended tools for streaming errors, so the client has no accumulator of its own to test.